**Step three of roster building: one agent per skill**

Adding dedicated specialists is the third step in building a multiagent roster in Claude Managed Agents (beta). A roster is the list of agents a coordinator may delegate to. Step one lists only `{"type": "self"}`, meaning copies of the coordinator, and step two adds a cheaper worker for reading. Step three applies once sub-tasks call for different skills. Each skill becomes a separate agent with its own model, a narrow `system` prompt and only the tools its job requires, and the agent's ID is placed on the roster alongside `{"type": "self"}`.